TRY, the Norwegian communications group, developed proposals 40% faster with Claude Enterprise, according to Anthropic's case study, which says the added speed improved the group's competitiveness. The same case study reports that TRY implemented over 50 use cases for Claude. Those use cases were spread across three kinds of teams: creative, strategy and technical.